**Design note: two places that control web tools in Claude Managed Agents**

Access for `web_search` and `web_fetch` is configured partly on the environment (the template for the session's container) and partly on the agent. Knowing which setting lives where explains most of their behavior.

**On the environment.** The effect depends on the kind of environment:

| Environment | Effect on `web_search` and `web_fetch` |
| --- | --- |
| `limited` networking | Bound by `allowed_hosts` |
| `unrestricted` networking | Not limited |
| Self-hosted | Not limited |

The first row holds even though both tools run on Anthropic's servers, outside the sandbox. The two tools react differently to a host that `allowed_hosts` does not match. `web_fetch` hands the agent an error result, while `web_search` leaves that host's results out of what it returns.

**On the agent.** Each tool has a `configs` entry in the agent toolset, and three settings go there: `enabled`, `allowed_domains` and `blocked_domains`.

**Recommended arrangement.** Set `enabled: false` on both tools for any job that has no need of the web. For a job that does need it, name the sites in the environment's `allowed_hosts` and repeat them in the tool's `allowed_domains`, or use `blocked_domains` to exclude some sites.

Consider an agent whose tool entry allows `api.example.com` while its `limited` environment omits that host. A `web_fetch` call to it still returns an error, since the environment's list does not match. Under `unrestricted` networking or self-hosting, the environment imposes no such check on these two tools.